The MCP connector comes last when giving an agent a Model Context Protocol (MCP) server's tools in self-hosted Claude Managed Agents. It adds the MCP server's URL to the agent. Before you save that agent, the host has to be in `mcp.allowed_hostnames` in the settings file and the change has to be applied. HTTPS is required for the URL, except when the host is a loopback address.